# Design Note: A Recurring Vendor Review Process in Claude Cowork

**Goal.** Every new vendor gets a scored first-pass risk memo without someone starting the review by hand, and every memo follows one standard.

**One shared standard.** The team's custom skill, `/vendor-risk`, was saved from an earlier review and carries its risk tiers, deal-breaker controls and memo format. Sharing it with teammates means procurement, security and legal score vendors the same way. Approvers read a consistent memo whoever ran the review.

**Memo requirements.** The review asks for a "clear go or no-go" and "required mitigations with owners", which gives procurement a decision to act on instead of a list to interpret. It also asks Claude to "cite the source document and section", so security and legal can check any finding without going through the whole packet again.

**Automation.** Claude receives access to the entire Vendors folder so that it sees each vendor as it is added. The scheduled task is created by opening Scheduled in the sidebar or by asking Claude:

```
Set up a scheduled task for weekdays at 9am: check Vendors for any new risk-review folder, run /vendor-risk against the docs inside, and write the scored memo and mitigation list to that folder.
```

**Constraint.** Because the Vendors folder sits on a computer, that machine has to stay on and awake with the Claude desktop app open for the scheduled task to access the folder.